A maintenance planner at a food packaging plant worries that the morning report will suffer because their maintenance software is not connected and work orders only come out as a nightly file. The morning-plant-pulse skill in the Claude for Manufacturing plugin (a reference implementation, not actively maintained) calls the absence of Limble, or of any other live CMMS (maintenance management system) connector, negligible for its chain. Its reasoning is that the chain is an overnight batch, so an export cadence is already the correct cadence: maintenance rows arrive in the same scheduled drop as production and planning. One condition applies. The freshness banner, which shows how current the data is, must name maintenance as an export-sourced input so nobody assumes it is live.